**Planned rotation of a transparency log signing key**

A planned rotation in the Access Transparency transparency log (beta, Compliance API) puts the new signing key into `log_keys`, the array returned by `GET /v1/compliance/transparency_log/keys`, before that key has signed anything. The rotation itself is a cutover: starting at some checkpoint, new checkpoints are signed by the new key in place of the one it replaces. Earlier keys remain in the list, which means a checkpoint saved ahead of the rotation still verifies afterward.